**Revoking EFS bucket access in a CloudFormation setup**

If CloudFormation created your IAM roles, you end Anthropic's access to a retired Amazon S3 bucket by deleting that bucket's stack, and both the bucket and its key survive. This applies to customer-owned storage in the Enterprise Frontier Safeguards (EFS) beta. To identify the right stack, look at the command you deployed with. It shows `anthropic-storage-<organization ID>` when role names are fixed, and `anthropic-storage-<RoleDigest>` otherwise.